When someone types "cancel", "stop" or "nevermind" to a Claude Managed Agents session, an ordinary message would be processed in order behind whatever is already queued. The client needs an event that skips past pending user messages and brings the session to `idle`. That event is `user.interrupt`, and it has this effect unless the session is paused at its budget.